**Q: Got a 400 deleting a file on the Claude API. Where's the actual reason?**

Look in the response body at `error.details.error_code`. That means the `error` object, then its nested `details` object, then the `error_code` field. For the Delete File endpoint (`DELETE /v1/files/{file_id}`, covered by the beta API reference), this field holds the specific code, such as `cmek_key_disabled` or `organization_on_hold`.

Reading it matters because all four codes listed for this endpoint share HTTP status 400. The other two are `claude_code_key_creator_not_member` and `cmek_key_network_blocked`. Keep in mind that Delete File can also return the general HTTP errors that apply to any Claude API method.